To read a Managed Agents agent on Amazon Bedrock into a Terraform configuration, you need only the agent's unique identifier. Pass that identifier as the String argument `agent_id`, the single required argument of the `anthropic_beta_bedrock_agent` data source. This data source belongs to the Anthropic Terraform provider (`anthropics/anthropic`), which is beta pre-release software and may introduce breaking changes as development continues.

```hcl
data "anthropic_beta_bedrock_agent" "lookup" {
  agent_id = "<agent ID>"
}
```